Silent tool failures are the ones Claude cannot work around during a binder-design session, while failures that reach a log it can usually handle, according to the Binder Gauntlet guide in anthropics/life-sciences. That is why the guide wants the setup check to run every tool's smallest example before real work starts. If a generator or predictor crashes at launch, or Claude cannot locate it, the tool is probably not on the path, its weights are missing, or an expected scratch-directory or environment variable is unset. The remedy is to write the exact command that works, along with its environment variables, into `TOOLS.md`, the user's tool description file.